A sales-analytics dashboard has Claude work through numbers over several rounds of conversation. The Go developer behind it rebuilds each request from the transcript and tool list alone, and asks whether anything else from earlier replies has to be carried forward.

One more value does. In a manual tool loop on the Claude Messages API, where the application issues each request itself, a response may come with a container, which is identified by an ID. Once a response has a container, that ID must be sent on every later request.

The rule includes resumed turns. The `pause_turn` stop reason (`anthropic.StopReasonPauseTurn` in the Anthropic Go SDK) means that a server-side tool hit its iteration limit, and the loop re-sends the history to continue. That re-sent request carries the container ID as well. The dashboard therefore stores the ID in a variable outside its `for` loop and includes it in each later `client.Messages.New` call.